Tomasz trains image classifiers on microscopy photos. He asks Claude to run the training and notices that the default environment offers no graphics card, although he owns a desktop with an NVIDIA card and his lab has a Linux server with several more.

GPU access in Claude Science depends on where the code runs. Anthropic's cloud, the default location, has no GPUs. Code running on your own computer can use NVIDIA GPUs and Apple silicon GPUs, both with extra setup. Code running on a server, lab machine, or cluster can use NVIDIA GPUs, and it can use Apple silicon GPUs with extra setup.

To train on his own hardware, Tomasz moves off the cloud default. He can complete the extra setup on his desktop, or connect the lab server so Claude Science uses its NVIDIA cards.